Neither the monthly spend cap of a usage tier nor a self-set spend limit acts as an instant cutoff on Claude Models on Google Cloud (Anthropic managed). Usage that just happened can need a few hours before it is counted. In that gap, requests may go on succeeding even though spend has already passed the cap or limit, and the customer is charged for them. The amount compared against either threshold is calculated at list prices, with no discount applied.